An office manager would like Claude to handle some clicking and typing on her computer, but she wants protections in place and a say in what happens. A friend sent her a link to the computer-use-best-practices quickstart in Anthropic's anthropics/claude-quickstarts repository, and she is unsure it fits.

That quickstart is a teaching scaffold. Its agent has full control of the mouse, keyboard and screen, with no safeguards against uploading sensitive screenshots, deleting data or operating any application. The README itself redirects people in her position: anyone who wants computer-use functionality with built-in safeguards and user-in-the-loop controls, rather than a teaching scaffold, is told to use Cowork. The link it gives for Cowork is https://claude.ai/downloads.